**Briefing: tags on chats and sessions in Claude Enterprise**

**What was announced.** On December 11, 2026, Anthropic announced in the Claude changelog that tags on chats and sessions were in beta. A tag, in this feature, is a label attached to a piece of work in Claude, and the value that the announcement describes is a cost code. Its example is CC-1042.

**What can be tagged.** Three kinds of work accept a tag under the beta: a chat, a Claude Code session, and a Cowork task. Once that work carries a cost code, admins can see the spend for it by tag.

**What changed.** Until this beta, projects were the only thing in Claude that could take tags. The announcement extends tagging from projects to individual chats, sessions and tasks.

**Who can use it.** Anthropic offers the beta to eligible organizations on Claude Enterprise. Both conditions apply: the organization has to be on the Enterprise plan, and it has to be eligible.

**The default state.** Tagging of chats and sessions starts out off. It stays off until someone with the Owner role goes to Organization settings > Organization > Tags, opens a tag, and sets Chats and sessions to Optional. An eligible organization whose Owner has not made that change still has the feature turned off.